**Which protections a subpoena response may touch**

Legal-related material almost always brings attorney-client privilege or work product into play, and communications with in-house or outside counsel often do. Trade secret, state privilege, common interest and, where it applies, HIPAA are further protections to check. A privilege log will be needed, and its format comes from the plugin's `CLAUDE.md` configuration file. This is how the privilege step is framed in `subpoena-triage`, the skill in the litigation-legal plugin of Anthropic's claude-for-legal repository that evaluates subpoenas served on a company.